On-brand, off-brand and unverifiable are the three flags that a user can receive after asking Claude whether a Canva design complies with a brand kit. They come from an audit covering five dimensions of the design, namely its color palette, its typography, its logo treatment, the tone of its copy and its overall consistency. The audit is performed by the brand-check skill, part of the Canva plugin in the Claude plugin marketplace.